**AWS samples for Claude apps gateway**

The AWS samples for Claude apps gateway are deployment samples maintained by AWS that cover a range of customer environments. Claude apps gateway is the private HTTPS endpoint that developers sign in to through their identity provider so that Claude Code sessions can reach Claude models, for example on Amazon Bedrock. The samples are on GitHub at https://github.com/aws-samples/anthropic-on-aws/tree/main/claude-apps-gateway.